**Q: I'm new to SEO. I want to find search terms where rival sites show up and mine is absent or doing poorly. Which part of the Semrush plugin for Claude should I look at?**

Look at `semrush-keyword-gap`, one of the skills in the Semrush Skills - Automations.app plugin in the Claude marketplace. It plans Semrush Keyword Gap comparisons and then prioritizes missing or weak terms against relevant organic competitors, that is, sites competing with yours in unpaid search results. The listing specifies that the comparison is against relevant competitors. If you are starting from a topic idea rather than from competitors, the plugin's `semrush-keyword-research` skill plans Keyword Magic Tool research instead.